Wen runs operations tooling for a sales team and wants her dashboard to learn when something happens in Zoom. She hasn't decided how the notifications should reach her server, and she also has to get the app authorized.

Her choices map onto three skills in the partner-built Zoom plugin for Claude, found in Anthropic's knowledge-work-plugins repository. The plugin's `zoom-general` reference skill sorts event notifications by delivery method. Notifications received as an HTTP push go to `zoom-webhooks`. Notifications received over a WebSocket, the option it describes as low-latency, go to `zoom-websockets`. If speed of delivery is her main concern, the WebSocket skill is the one that matches.

Authorization is a separate route. Implementing OAuth authentication goes to `zoom-oauth`, which the `zoom-general` skill lists as covering all grant types.